**We had a really calm rotation, no incidents at all. What should the Incidents part of the handoff say? I was thinking "None" so people know it wasn't forgotten.**

Leave the section out. The writing rules in the `oncall-handoff` report template, which ships with the claude-tag-oncall plugin for Claude Tag, say to drop empty sections and never write "None" or "N/A". The heading is deleted along with its guidance text, so a window with no incidents has no Incidents section. This matches how the template describes its size: five sections, and fewer on a quiet window. If your team's playbook, runbook, imported custom-instructions doc, oncall memory or a person in the channel defines a different template, that one takes precedence.